Ad-manager, a skill in Anthropic's Small Business plugin, instructs Claude to state the absolute monthly dollars before and after for every ad budget change that is executed. A percentage is still allowed. In the skill's words, "The percentage can stay. It just cannot travel alone." The reasoning is that "Cut it by 30%" is a number the owner cannot feel, so they may approve it and later discover on the bill something they never pictured.